The Guidepoint plugin's page in the Claude marketplace has a Tools list with a single entry:

```
search_library
```

No other tool is named there. Guidepoint is the plugin that offers real-time access to trusted expert knowledge, and its listing says that Claude pulls verbatim excerpts from compliance-reviewed expert interview transcripts, with each transcript linked inline.